`claude mcp add` can connect any remote Anthropic Directory server to Claude Code, but Anthropic does not scan the MCP skills of a Directory server added this way. Scanning is limited to third-party Directory connectors added on claude.ai and to custom connectors in Enterprise organizations that keep security scanning on. Skills from all other connectors and servers go unscanned. Skills can direct Claude to run code, and servers can change skills at any time, so add only servers you trust.